A language-exchange app's developer has set up timed agents on the hosted Claude Managed Agents service before. Now the company runs its own server, and she wants a weekly agent that works from an uploaded spreadsheet of lesson topics.

Most of what she knows carries over. With self-hosted Claude Managed Agents, she points her client at the company's server and creates a scheduled deployment (an agent run at set times) the same way as on the hosted service. The self-hosted server is stricter in two places:

- Initial events must be user messages.
- Resources must be memory stores.

The spreadsheet plan therefore fails as designed, because a scheduled deployment on her server can't use an uploaded file, and it can't use a repository either. What she can supply is a memory store as a resource and user messages as the initial events.